`resource` and `authorization_servers` are the key fields of an MCP server's protected resource metadata, the RFC 9728 document Claude fetches after a `401`. The `resource` value is the MCP endpoint URL, and it must match the MCP URL that the user adds in Claude. The `authorization_servers` list holds the real issuer. The example TypeScript server for lazy authentication is its own issuer, so it lists its base URL:

```ts
function protectedResourceMetadata() {
  return {
    resource: `${BASE_URL}/mcp`,
    authorization_servers: [BASE_URL],
    bearer_methods_supported: ["header"],
  };
}
```